# Pre-release checklist: work the SDK leaves to your browser driver

The Anthropic TypeScript SDK ships the abstract class `BetaAbstractBrowserToolset20260801` for its beta browser toolset (`browser_toolset_20260801`), but no driver. Several duties fall to the subclass you write. Check each before shipping.

- [ ] **Field validation.** The SDK's own input checks are limited to two: `url` in `navigate` is a string, and `paths` and `document_ids` in `file_upload` are lists of strings. Every other missing or malformed field needs a `ToolError` from your code.
- [ ] **Duration limits.** A `wait` or `hold_key` call with a `duration` longer than the driver supports also gets a `ToolError`.
- [ ] **No in-place edits.** Nested input values, `input.target` for example, are shared with the message history. Replace them rather than changing them.
- [ ] **Safe merges.** Recursive merges of `input` skip the keys `__proto__`, `constructor` and `prototype`, which arrive just as the model sent them.
- [ ] **Text length.** Output from reading members like `get_page_text` is never truncated by the SDK, so the driver bounds it. Strings are text for the model, and an action such as a click returns one line at most. Return types follow the base-class signatures.
- [ ] **Image size and frame.** Screenshots cover the viewport, not the full page, at device scale factor 1, unless you scale coordinates yourself, because coordinates are viewport pixels in a full-viewport frame. The SDK does no resizing, and the API rejects images over the model's limits.
- [ ] **Complete state reports.** The `browserState(ctx)` option returns all open tabs and drains pending changes: tabs opened and downloads, typed as `BetaBrowserStateChange`.
- [ ] **Dialogs.** No member answers a native dialog, so each one the driver dismisses is reported as `{ type: 'dialog_dismissed', kind, message }`.